An IT administrator at a retailer on Claude Enterprise keeps getting the same ticket: staff can't find a way to send their docs to an agency contact's address.

Inviting outside people to an artifact by email (in beta) depends on a setting on Team and Enterprise plans. **Email invitations outside your organization** must be on in Organization settings > Artifacts. It is on by default on Team plans and off on Enterprise plans, which explains the tickets. Users who don't see the option should ask an Owner or Primary Owner.

An Enterprise Owner can instead turn on **Email invitations within your parent organization**, which allows invitations only to colleagues in the company's other organizations; it wouldn't cover the agency. If the organization has a HIPAA-ready configuration, Owners and Primary Owners can't turn on either setting.